# Support reply: which settings follow from your store backend on self-hosted Claude Managed Agents

> We run our self-hosted Claude Managed Agents server with `store.backend: memory`. We'd like to tune `scheduler.max_concurrent_turns`, allow 500 live agents per workflow run, and store Files API contents in S3. What should we set?

All three requests depend on `store.backend: postgres`.

**Turn capacity.** `scheduler.max_concurrent_turns` (`CMA_SCHEDULER__MAX_CONCURRENT_TURNS`) applies to `postgres` only, as does `scheduler.claim_poll_interval`. The interval sets how often a server with a free turn slot looks in the database for waiting work (default `1s`, minimum `50ms`). On `memory`, your control is `limits.max_active_sessions`, the number of sessions that run a turn at once. It defaults to `64`, `0` means no limit, and it applies to `memory` only.

After a move to `postgres`, the default of `128` lets each server run 128 turns plus 32 subagent turns. Those extra slots are a quarter of the setting, with a floor of 4. Workflow agents get their own limit, the same size as the setting, whose minimum is `1`.

**Workflow agents.** The ceilings depend on the backend, and each setting has a minimum of `1`:

| Setting | Maximum on `memory` | Maximum on `postgres` |
| --- | --- | --- |
| `workflows.max_live_threads_per_run` | `128` | `2000` |
| `workflows.max_live_threads` | `128` | `2000` |
| `workflows.max_agents_per_run` | `2000` | `10000` |

A value of 500 is out of range on `memory`.

**S3.** Once you are on `postgres`, set `files.store.backend: s3` and give the bucket's name in `files.store.s3.bucket`. Add `files.store.s3.region` unless `AWS_REGION` is set, because that variable supplies the default.